Tier 4 of the five search tiers in the customer-research skill, part of Anthropic's customer-support plugin, is "External Sources". It includes web search, which covers official documentation, blog posts and community forums. Public knowledge bases, help centers and release notes belong to it as well. The tier's last item is third-party documentation, meaning material from integration partners and complementary tools.